**Q: For back pay, the employment-legal termination-review skill hands off to `wage-hour-qa` Step 2a. What goes into that calculation?**

As the termination-review skill in Anthropic's anthropics/claude-for-legal repository describes it, the regular-rate scaffold in Step 2a has four parts:

- **Regular rate:** it includes the §207(e) inclusions, namely non-discretionary bonuses, commissions and shift differentials.
- **Overtime premium:** 0.5× applies when straight time was already paid for the overtime hours, and 1.5× applies otherwise.
- **Liquidated damages:** these are added under §216(b).
- **Statute of limitations:** the period under §255(a) is 2 years, or 3 years if willful.

Any back-pay number that results carries the tag `[verify — consult wage-and-hour counsel before asserting or paying]`.